**Nobody reads the output live, so is there any reason to stream?**

*It's a background Go worker that asks Claude for long reports with a high `MaxTokens`. I thought streaming was purely for showing text as it arrives.*

There is a reliability reason. Some networks might close a connection once it has been idle for a certain period. With a large `MaxTokens` on a non-streaming Messages request, that can make the call fail or time out before any response from Anthropic reaches your worker.

For that reason, avoid pairing a large `MaxTokens` value with non-streaming calls in the Anthropic Go SDK, and consider the streaming Messages API for longer-running requests, whether or not a person is watching. In Go, the streaming method is `client.Messages.NewStreaming()`.